**How do I take a workspace off a federation rule in the Claude API, and can I do it with my Admin API key?**

Use Remove Federation Rule Workspace, one of the Claude API's beta Organization endpoints. It is a `DELETE` request that names both the rule and the workspace in its path:

```
DELETE /v1/organizations/federation_rules/{federation_rule_id}/workspaces/{workspace_id}
```

Your Admin API key won't work here, because this endpoint does not accept Admin API keys. It requires an OAuth access token that carries the `org:admin` scope. You can get such a token in two ways: through a workload identity federation (WIF) rule, or by logging in with this command:

```
ant auth login --scope org:admin
```